**The budget alert that stopped arriving**

Owen in finance used to get emails about a workspace's API spending, and they have stopped. He suspects that either the cap or the recipient list changed. An administrator can check both in the Claude Compliance API activity feed through `GET /v1/compliance/activities`.

Workspace-level API spend limits appear under three activity types. `workspace_spend_limit_created` marks a new limit, `workspace_spend_limit_deleted` marks a removed one, and `workspace_spend_limit_updated` means the amount changed. A fourth type, `workspace_spend_limit_alert_emails_updated`, is recorded when the workspace's spend limit alert email recipients are updated.

```http
GET /v1/compliance/activities?activity_types[]=workspace_spend_limit_deleted&activity_types[]=workspace_spend_limit_alert_emails_updated
anthropic-version: 2023-06-01
```

Claude Code limits for members are tracked separately, under types beginning with `workspace_member_spend_limit_`.